**Q: I'm having a model grade my Claude prompt's outputs. Do I need to tell it what "good" means, or can I leave that open?**

Spell it out. Claude Academy's course Claude with Google Cloud's Vertex AI says to define specific criteria that your prompt should meet. Doing so helps the evaluation model, the one that scores the outputs, grade consistently, and it gives you clear targets for improvement. In the course's example of a prompt that generates a one-day meal plan for an athlete, good output should include three things:

- A daily caloric total
- A macronutrient breakdown
- Meals with exact foods, portions and timing

For your own prompt, write an equally concrete list of what the output should contain.